Colorize Photos: An Overview of the Plugin

Colorize Photos is a plugin listed in the Claude marketplace. Its job is to take black and white photos from a person's MegaScenes library and bring them back to color. The listing names the kinds of pictures it is meant for: family photos, old portraits, weddings and places. It also makes a claim about fidelity, saying that the colorized result has "the same composition and the same people" as the original.

The plugin is made of two components. The first is the Megascenes Colorize Photos connector, which connects to megascenes.com. The second is a skill, and its name is colorize-photos. The spelling of these names differs slightly: the listing writes the library as "MegaScenes," the connector as "Megascenes Colorize Photos," and the skill in lowercase with a hyphen.

The skill carries a description of the situations it is for. That description says to use colorize-photos whenever a person asks for a colorized photo, and it gives three sample phrasings of the same kind of request: "colorize old photos," "colorize black and white photos" and "photo colorizer." The description adds that the skill delivers the result as a finished file.

Taken together, the input is a black and white picture held in a MegaScenes library, and the output is a finished file showing that picture in color.